The release checklist at a wine importer has three steps for a new Claude add-on: register an empty entry, upload the first build, then switch it on. The developer automating it looks for three matching endpoints.

Only one is needed. In the Plugins API for Claude Enterprise organizations, `POST /v1/organizations/plugins` creates an organization-owned plugin, stores its first version, and makes that version the served version, meaning the one members are served. The call returns the plugin and requires an Enterprise Admin API key with `write:plugins`. An excerpt from an example response:

```json
{
  "served_version_id": "pluginver_01Km7tL4pR9xF5sU2zV3jP6q",
  "served_version_pinned": false,
  "latest_version_id": "pluginver_01Km7tL4pR9xF5sU2zV3jP6q",
  "organization_installation_preference": "available",
  "organization_installation_preference_inherited": true
}
```

Here the served and latest IDs match and the plugin is not pinned. The organization-wide installation value `"available"` is inherited, which means it comes from the marketplace's default.